Component View, in the Zoom Meeting SDK for Web, is the option that the Zoom plugin's Component View (React) example recommends under two stated conditions. The first is that the developer wants an embeddable meeting experience inside their own UI. The second is a preference for Promise-based APIs and more layout control. This guidance comes from the partner-built Zoom plugin for Claude in Anthropic's knowledge-work-plugins GitHub repository.